The `beta:` prefix on subcommands of the Anthropic CLI (`ant`) takes care of a request header. When a subcommand carries that prefix, `ant` automatically sets the right `anthropic-beta` header on the Claude API request. This is one of the CLI's advantages over `curl`, since the developer does not have to supply the header for such a subcommand.